**Turning tool arguments into safe HTTP header text (MCP)**

Safe transmission and protection against injection attacks are the two reasons that a Model Context Protocol (MCP) client cannot copy raw tool arguments into HTTP headers. The client first produces a string form of each argument: booleans are written in lowercase as `"true"` or `"false"`, integers are written in decimal (`-7`, `42`), and strings are left unchanged. This type conversion is the first step of the value encoding that Streamable HTTP clients MUST apply, in protocol version 2026-07-28, to every parameter value sent in an `Mcp-Param-{Name}` header.